**How many `browser_state` blocks fit in one result, and who can send them?**

*Terse version, please. I'm validating outgoing results.*

One at most among toolset member results, and only for browser use. In the Claude API, a `tool_result` that answers a member tool of the browser use toolset may contain `text` and `image` blocks and may add a single `browser_state` block.

Give the tab-management members their own validation rule: their results consist of the `browser_state` block alone, without text or images. Computer use member results are limited to `text` and `image`. Your validator should also confirm that each member result echoes the `toolset_name` of its `tool_use` block (`"browser"` or `"computer"`), because a result without it is rejected.